**How does Claude build the Claude Docs when running k12-lesson-differentiation, and what happens if one fails?**

Under the skill's instructions in anthropics/k12-teacher-skills, Claude writes the teacher plan Doc first and titles each Doc with the lesson and the document's name. Each Doc contains everything from the matching document in `differentiation.json`, the file holding the lesson's content, in the same order. A `number_line` block goes in as a picture, following Claude Docs' own instructions. Claude reads the first Doc back before writing the others. If a Doc can't be created, Claude makes that document into Design pages instead and does not mention Docs to the teacher.